Two features are on the roadmap of a beekeeping supply app: a chat where hobbyists ask about hive care, and a button that produces a season-end honey yield report. The developer planned to start both kinds of session identically.

Claude Managed Agents (beta) offers two kickoff events, and the job decides between them. A session whose job is one deliverable (an artifact, a report, a PR, a dataset) should begin with `user.define_outcome`. That event sets an outcome: a `description` of the task and a `rubric`, which the harness uses to iterate, grade and revise until the work passes, reaches `max_iterations`, or is interrupted. The yield report belongs here.

Plain `user.message` suits conversational sessions and agents that answer a stream of questions or requests, such as Q&A, support or a solver. The hive-care chat starts that way, with no outcome attached to its answers.